**Q: I've got a pile of dense reports and some data for a research project, and honestly I'm not even sure what angle to take yet. Can Claude help at this messy stage?**

Yes, research and analysis is one of the areas where Claude, Anthropic's AI assistant, excels. Since you haven't settled on a direction, start by asking Claude to explore possible research angles with you. You can upload the reports, and Claude will help you make sense of the complex information in them. It can also analyze your data to surface meaningful insights and compile your findings as the project takes shape. Working with long uploads is possible because of Claude's large context window, which lets it consider extensive materials in a single conversation.